**I believed thinking was a one-time output charge. So why would it affect input costs on later turns with Claude Sonnet 4.6?**

Your belief is half right. On the Claude API, thinking tokens are billed as output tokens once, when they are generated. What happens afterward depends on whether the model keeps thinking blocks from previous turns. Claude Sonnet 4.6 keeps them by default, so those blocks become part of the input of later requests and are billed as input tokens, the same as the rest of the conversation history. On a model that strips previous thinking blocks, such as Claude Haiku 4.5, they aren't carried forward as input tokens for subsequent turns.